**`behavesAs` in Claude Desktop on third-party (3P)**

`behavesAs` is a field on an `inferenceModels` entry that names the Claude model behind an ID which Claude Desktop can't identify, such as a gateway routing alias. Set it to that Claude model's ID, and the entry gains that model's controls in the picker. Without it, an ID that names no specific Claude model has no **Effort** control, and users can't change its effort level. The in-app configuration window shows the field as **Claude model behind this ID**. It requires Claude Desktop 4.29.0 or later.